Team and Enterprise customers get one beta artifact kind that Claude lists for those two plans specifically, apart from the kinds included on every plan or on all paid plans. That kind is Claude Motion. Whether a given member can use it also depends on the organization's owner, who chooses which kinds of artifacts are allowed for the people in that organization.